The Documentation pathway in the MCP Contributor Ladder (SEP-2148, created 2026-01-15) makes writing and upkeep of docs a recognized way to advance through the roles of the Model Context Protocol project. It names four kinds of work: user guides and tutorials, API documentation, architecture documentation, and maintaining content currency, which means keeping existing material up to date. SEP-2148 has Final status and is kept as a historical record of the ladder as it was accepted.